**We've set up a handful of connectors for Claude and I'm curious which ones people actually touch. Can I pull that through the API somehow?**

You can. The Claude API's organization Analytics endpoints include Get Connector Usage, which reports usage for each connector on a given day:

```
GET /v1/organizations/analytics/connectors
```

The data is per connector, so you can compare one connector's usage with another's for the same day. The endpoint uses cursor-based pagination, which means that the list is returned in pages and you follow a cursor to read the rest. `AnalyticsConnectorActivity` is the Analytics API object that holds per-connector activity data for a given day.